**Q: For Managed Agents, which operations does the `claude-api` skill show in my own language? And does it know where the product can run?**

Its language-specific docs for Claude Managed Agents (beta) cover four tasks: creating persistent agents, starting sessions, streaming events, and handling tool confirmations. They exist for Python, TypeScript, C#, Go, Java, PHP, Ruby, and cURL.

On your second question, yes. The skill, an open-source Agent Skill that ships with Claude Code, documents deployment constraints, meaning which platforms support Managed Agents. For platforms that don't, it points to the Messages API with tool use as the alternative.